Kick is a plugin listed in the Claude marketplace on claude.com, where its page is claude.com/marketplace/plugins/kick-co. The listing offers an "Add to Claude" link and summarizes the plugin in one line: "Search, categorize, edit, and report in Kick." The product behind the plugin, also called Kick, is described in the listing as an accounting ledger.